**Delivery timing of the Agent SDK's hook messages**

`SDKHookStartedMessage`, `SDKHookProgressMessage` and `SDKHookResponseMessage` report a hook starting, running and finishing in the TypeScript Agent SDK. Claude Code delivers all three to the message stream immediately, including while a `SessionStart` or `Setup` hook is still running during session startup. Versions v2.1.169 through v2.1.203 batched them for those two hooks instead. For a session started with `startup()`, the messages reach the app once it calls `.query()` and iterates the result.